**Alternatives that SEP-1613 rejected**

SEP-1613, created on 2025-10-06, made JSON Schema 2020-12 the default for Model Context Protocol (MCP) schemas after rejecting three other designs. Draft-07 as the default was turned down following community feedback as an older, less capable version. Having no default was judged unnecessarily verbose because of the added boilerplate. Treating multiple versions as equal was rejected for creating unpredictability and fragmentation. The proposal still permits an explicit `$schema` declaration, which supports migration paths for existing schemas, gives flexibility without protocol changes, and follows JSON Schema best practices.